**Code review question: a colleague added a `retrieve` call ahead of our Claude Tag secret rotation. Is that step redundant?**

Keep it. The hosts and settings stored on a Bundle credential, including any token endpoint, apply to the new secret, and someone else might have changed them since you last looked. Reading the credential first lets you confirm them before you rotate.

With the Python SDK for the Claude Tag API (beta, Claude Enterprise organizations only):

```python
import anthropic

client = anthropic.Anthropic()

credential = client.beta.organization.claude_tag.bundles.credentials.retrieve(
    "apc_01SvpyRQK3nN6eH9uhRA7n1q",
    bundle_id="capp_011CZkZjLP1cWxj5EtMmdgbq",
)

print(credential.allowed_hosts)
```

Compare the hosts and settings with what you expect, and send the update only if they match. The read needs an Enterprise Admin API key with `read:claude_tag`, and the rotation needs `write:claude_tag`.